**Signed out again in the Browser pane**

A web developer works on a remote server through an SSH session in Claude Desktop's Code tab. She keeps having to log in to her staging site again, and a company intranet page won't load in the built-in browser.

The Browser pane in SSH sessions changed in v3.1623.0 (2026-10-20), and the change was marked breaking. Sign-ins are kept separate for each session and last only until the app quits. Localhost, which here means her own computer, and private-network addresses open only when she types them. Intranet sites at public-looking names no longer open, even when typed.

She should expect to sign in for each session and again after quitting. Localhost and private-network addresses she types in herself. The intranet site with a public-looking name has to be opened somewhere other than that pane.